**Activity types for organization membership**

Four Activity Feed activity types in the Claude Compliance API surface organization-membership events:

- `org_deletion_requested`
- `org_deleted_via_bulk`
- `org_parent_join_proposal_created`
- `org_join_proposal_decided`

Watching them is one way to follow changes. The other is to relist `/v1/compliance/organizations` periodically, following the `next_page` pagination token through all pages on each pass.